A security analyst reviews every change that touches her company's Model Context Protocol (MCP) integrations. A teammate forwards a new MCP policy on retiring features and asks whether it opens any attack surface.

The policy is SEP-2596, Specification Feature Lifecycle and Deprecation Policy, created 2026-04-17, and it identifies no security implications. It is a governance change with no new protocol surface, transport, authentication flow or trust boundary.

Her notes can record one indirect benefit: a predictable way to retire features later found to be unsafe. The Expedited removal clause lets Core Maintainers shorten the twelve-month minimum deprecation window for an active security risk. That means a vulnerability with a published security advisory or documented in-the-wild exploitation, for which no in-place mitigation exists. The shortened window must still give at least ninety days between the feature becoming Deprecated and its earliest removal.